**I'm trimming cma-dispatcher's Role. Can I drop `patch` on `sandboxes`, or is it used for something?**

Keep it. cma-dispatcher uses the `patch` verb on `sandboxes` to suspend and resume a sandbox, and both `-claim-mode sandbox_claim` and `-claim-mode direct` require it.

The field involved depends on the Kubernetes Agent Sandbox API version. On `v1beta1` suspension is set by `spec.operatingMode` (`Suspended` / `Running`), and on `v1alpha1` by `spec.replicas` (`0` / `1`). On the direct path the Sandbox is also the session handle, the object the dispatcher tracks a session by, so `patch` on `sandboxes` covers the `anthropic.com/last-active` annotation there too. The preflight RBAC check tests that the dispatcher's ServiceAccount is allowed this verb.